Five steps take a user from no settings file to a configured Claude Code plugin when a command does the work. First the command asks about configuration preferences. It then creates `.claude/my-plugin.local.md` with YAML frontmatter and fills in values according to what the user answered. Fourth, it tells the user the settings are saved. Last, it reminds the user to restart Claude Code, which hooks need in order to recognize the changes. This setup-command sequence is given by the plugin-settings skill in the plugin-dev plugin (anthropics/claude-plugins-official).